rust-analyzer-lsp is a plugin for Claude Code, kept in the `plugins` folder of Anthropic's GitHub repository anthropics/claude-plugins-official. Its README describes it as a "Rust language server for Claude Code, providing code intelligence and analysis." The `plugins` folder is where the repository holds internal plugins that Anthropic develops and maintains, and the plugin's README sits at `plugins/rust-analyzer-lsp/README.md`.